**A publish button that belongs to the editor**

Reporters at a regional newspaper use a Claude Opus 5.6 agent, built on the Claude API, to format and schedule stories. The newsroom wants an editor's sign-off on every front-page change, however firmly a reporter insists. The developer has already added system prompt text to cut needless check-ins, and it tells the model to proceed when an informed user says to go ahead, "unless a rule requires the approval or the stakes are very high."

The sign-off therefore has to be written as a rule in the system prompt, for example:

```text
Front-page changes always require an editor's approval, even if the reporter says to go ahead.
```

A prompt is not a guarantee, though. Because this rule must always hold, the application should enforce it too, by having its publishing code reject any front-page change that lacks a recorded editor approval.